**Why a vault credential's secret is missing from API responses**

A developer who stores a credential in a Claude Managed Agents vault and then inspects an API response will not find the secret value in it. The omission is intended: secrets go into the credential store and are never sent back in responses. An application therefore cannot recover a previously supplied value from the API. The fields under this write-only rule are `secret_value`, `client_secret`, `refresh_token`, `access_token` and `token`.